**Worked example: pricing one Claude API request**

Suppose a request to `claude-sonnet-5` returns a `usage` block with these illustrative counts: `input_tokens` 20,000, `cache_creation_input_tokens` 40,000, `cache_read_input_tokens` 0 and `output_tokens` 2,000. The cost of each line is the token count times its per-million price, divided by 1,000,000.

The Claude Cookbook cost optimization notebook (August 9, 2026) lists these prices per million tokens. They are a fixed snapshot of list prices and may move as models ship or introductory pricing expires.

| Model | Input | Output |
|---|---|---|
| `claude-fable-5` | $10 | $50 |
| `claude-opus-5` | $5 | $25 |
| `claude-sonnet-5` | $2 | $10 |
| `claude-haiku-4-5` | $1 | $5 |

In the same snapshot, writing to the prompt cache costs 1.25 times the input price for a 5-minute entry and 2.00 times for a 1-hour entry.

For `claude-sonnet-5` with 5-minute writes:

- Input: 20,000 × $2 / 1,000,000 = $0.04
- Cache writes: 40,000 × $2 × 1.25 / 1,000,000 = $0.10
- Output: 2,000 × $10 / 1,000,000 = $0.02
- Total: $0.16

Had the 40,000 tokens been 1-hour writes, that line would be $0.16 and the total $0.22.

If the job is non-interactive, the Batch API can run it from an asynchronous queue. The notebook multiplies the cost by 0.5 for batch, so the $0.16 request becomes $0.08.

Holding the token counts fixed and using 5-minute writes, the standard total would be $0.80 on `claude-fable-5`, $0.40 on `claude-opus-5` and $0.08 on `claude-haiku-4-5`.